**Q: I want to give my agent lots of Agent Skills, but I've been holding back because I assume all those instructions get loaded at the start of every chat. True?**

That isn't how it works. Agent Skills use progressive disclosure, which lets an agent access many skills without loading all their instructions up front. It proceeds in three stages:

1. **Discovery:** when the chat session starts, the agent scans the default skill directories and reads only each skill's `name` and `description`.
2. **Activation:** when your request matches a skill's description, the agent loads that skill's full `SKILL.md` body into context.
3. **Execution:** the agent follows the instructions in the body, adapting them to your request.

A `roll-dice` skill's commands, for instance, enter context only when you ask about rolling dice.